Renewal of the Claude for Government gateway certificate, or a new certificate from the agency's TLS inspection, changes the fingerprint that Claude Code users trusted when they first connected. The administrator verifies the replacement fingerprint with the Anthropic representative or the inspection team and distributes it. Users then enter `/login` at the Claude Code prompt, accept it, and repeat their sign-in. The command-line tool (early access in Claude for Government) announces the change with `TLS certificate changed since you connected`.